**I administer Claude for Government for my agency and assumed I could switch on Microsoft 365 entirely from the Claude portal. Is there anything I need from our Microsoft team first?**

Yes, and their part comes before yours. The Microsoft 365 connector, which lets Claude reach Microsoft 365, begins in Microsoft Entra. An Entra administrator has three tasks:

1. Register an application.
2. Approve that application's permissions.
3. Send you two values, the tenant ID and the client ID.

With those two IDs in hand, you finish the setup on the Config page of the Claude for Government web portal, where you also check that the Access setting matches what Entra approved.